Nothing happens when users of a crossword-building tool ask its agent to run a script: the pod meant to run it never comes up. The tool uses self-hosted Claude Managed Agents on Kubernetes, where each session gets its own sandbox pod.

The place to look is the log of that pod's `worker` container. A sandbox tests addresses that should be blocked and doesn't start if it can connect to one. On failure it logs `refusing to start: this pod can still reach`, followed by the address.

Three common causes are worth checking against that address:

- The network plugin isn't enforcing policies for the address's IP version, which may be IPv6.
- A network policy or host firewall rule of your own opens the address. Exclude sandboxes from it.
- The address is a node's DNS server, meaning NodeLocal DNSCache or LocalDNS on Azure Kubernetes Service. Turn that server off.